**Q: What is Claude for Manufacturing, and can I expect support if I file a bug?**

Claude for Manufacturing is a plugin in the anthropics/claude-plugins-official GitHub repository. It has twelve skills for plant work, such as quoting make-to-order jobs, writing nonconformances and 8Ds, diagnosing breakdowns and reporting the morning numbers.

Don't count on support. Its README describes it as a reference implementation that is not actively maintained or monitored and does not accept contributions, and it warns that issues and pull requests may not receive a response. The project is provided AS IS, without warranty.